Every quarter, Marcus, a release engineer at a logistics company, repeats the same chore across many repositories. He reads unfamiliar code, changes several files, runs the test command, and works through a checklist. A script of find-and-replace rules keeps breaking because each repository is laid out differently.

An agent built with the Claude Agent SDK suits this job. The SDK lets developers programmatically build AI agents with Claude Code's capabilities, and those agents can be autonomous. They can understand codebases, edit files, run commands, and execute complex workflows. Each ability matches a part of Marcus's chore: reading the repository, changing the files, running the tests, and carrying out the multi-step checklist. To build it in TypeScript, he installs the npm package `@anthropic-ai/claude-agent-sdk`.